Before approving a new tool for his team, an engineering manager asks two questions: who runs the server behind it, and does it see different data from what engineers already look at?

For the CircleCI connector for Claude, both have stated answers. The connector is the CircleCI MCP Server, a remote server that CircleCI itself hosts. It connects Claude directly to a user's CI/CD pipelines, the automated build and deployment processes configured in CircleCI. What it offers is a conversational interface to pipeline, workflow, job and artifact data, and this is the same data an engineer would normally reach through the CircleCI CLI (its command-line tool) or the CircleCI dashboard. The difference lies in how people get to it: by asking Claude in plain language.